# Worked example: reconciling a shop that uses MYOB, Shopify and Gusto

Suppose an owner keeps the books in MYOB, sells through Shopify, runs payroll in Gusto and asks Claude to reconcile last month. The month-end-prep skill in Anthropic's small-business plugin directs how each system is handled.

**The ledger.** MYOB can provide the profit and loss report and the accounts receivable and payable balances. It holds no bank balances, so the owner has to supply a bank statement for the bank side of the close.

**The store.** Shopify's settlements get a full reconciliation leg of their own. The skill singles them out because orders, payouts and fees are each recorded differently, and unexplained gaps commonly start there.

**Payroll.** From Gusto the skill takes four month totals: gross pay, employer taxes, net pay and contractor payments. QuickBooks Payroll would fill the same role. In Step 5a these totals are compared with the payroll expense in the ledger, which checks the books against the amounts paid and not the amounts planned. According to the skill, nothing at the per-person level goes into the close packet, the files exported at the end.

**One more tool.** The owner then mentions a tool that the skill does not name. The skill calls its named connectors "the tested paths, not a wall" and tells Claude to offer `build-connector`. That looks in the connector directory first, uses Zapier if the tool is not there, and never hand-builds against a raw API. After the connection is made, the new tool is one more optional connector, subject to the same approval gates.